The zoom-mcp skill of the partner-built Zoom plugin, in Anthropic's knowledge-work-plugins repository, sets a rule under the heading "When to Hand Off to REST". If a user asks for a deterministic operation, such as creating a meeting, rescheduling one, updating meeting settings or deleting a meeting, Claude is told to route the request to the plugin's rest-api skill (`rest-api/SKILL.md`). It should do this instead of assuming that the current Zoom MCP (Model Context Protocol) surface exposes meeting CRUD, meaning create, read, update and delete operations on meetings.